**Q: How do I know when a background task goes from running to done? TypeScript Agent SDK.**

Listen for `SDKTaskUpdatedMessage`, which has `type: "system"` and `subtype: "task_updated"`. The TypeScript Agent SDK emits it when a background task's state changes, for example when it moves from `running` to `completed`. The changes arrive in an object named `patch`. Keep a local map of tasks keyed by `task_id` and merge each `patch` into the matching entry instead of overwriting the entry:

```typescript
import { query } from "@anthropic-ai/claude-agent-sdk";

const tasks = new Map<string, Record<string, unknown>>();

for await (const message of query({ prompt: "Run the build in the background" })) {
  if (message.type === "system" && message.subtype === "task_updated") {
    tasks.set(message.task_id, { ...tasks.get(message.task_id), ...message.patch });
  }
}
```